Listing code that talks to a busy self-hosted Claude Managed Agents server should be ready for a call that hangs as long as 60 seconds and then fails. The failure carries the status code `529`. Handle it by reading the `retry-after-ms` header and retrying once that time has passed. If it keeps happening, ease the pressure on the server with smaller page sizes or fewer simultaneous list requests.